# How to reconstruct the history of an MCP tunnel from compliance activities

The Compliance API endpoint `GET /v1/compliance/activities` lists activities for the authenticated tenant. These steps rebuild what happened to one MCP tunnel.

**1. Request the tunnel activity types.** Filter with `activity_types[]`, which cannot be combined with `exclude_activity_types[]`.

```
GET /v1/compliance/activities?activity_types[]=tunnel_created&activity_types[]=tunnel_archived&activity_types[]=tunnel_certificate_added&activity_types[]=tunnel_certificate_revoked&activity_types[]=tunnel_token_revealed
```

**2. Page to the end.** A page can hold fewer than `limit` activities while `has_more` is `true`, so continue until `has_more` is `false`.

**3. Group by `tunnel_id`.** All five types above carry that field.

**4. Start from `tunnel_created`.** This activity records the tunnel's creation. Check whether it has `tunnel_token_id`. That optional field appears only when creating the tunnel also issued its token, which the create response returns once. A tunnel whose token is revealed separately has no such value on its creation record.

**5. Add the reveals.** Each `tunnel_token_revealed` activity shows that the tunnel's Cloudflare connector secret was revealed to the caller, and it gives both `tunnel_id` and `tunnel_token_id`.

**6. Track the certificates.** Adding an inner-TLS CA certificate to the tunnel produces `tunnel_certificate_added`, and revoking one produces `tunnel_certificate_revoked`. Pair the two by `certificate_id`, because both always include it, whereas `certificate_fingerprint` is optional and can be null.

**7. Look for `tunnel_archived`.** It records that the MCP tunnel named in `tunnel_id` was archived.